Hikers using a guided-trek app currently see raw JSON, `{"event_id": "evt_123", "status": "created"}`, after Claude books their briefing. The developer wants a friendly sentence and a clear sign that the exchange is over.

Both arrive in the Claude Messages API's second response. In a single-tool, single-turn exchange, sending the tool's output back in a `tool_result` block leads Claude to write a natural-language answer, and `stop_reason` changes from `"tool_use"` to `"end_turn"`. With the Python SDK, where `followup` is that second response:

```python
print(followup.stop_reason)
final_text = next(block for block in followup.content if block.type == "text").text
```

In Claude Platform's calendar example with `claude-opus-5-6`, the expected text reads "I've scheduled your 30-minute sync with Alice and Bob for Monday, March 30 at 10am." Tasks that need several calls require a loop that continues until `stop_reason` is no longer `"tool_use"`.